During grant season, a researcher at a nonprofit keeps using up everything her seat allows in Claude. Her workaround is to hand unfinished drafts to a colleague who still has room. The administrator checks Organization settings > Organization and access and sees "Standard" and "Premium" seats.

Those names identify a legacy seat-based Claude Enterprise plan, where each seat's flat monthly fee includes a usage allowance. On these plans, usage credits are available so that team members can continue working after reaching their seat's included limits, which fits the researcher's problem. The arrangement is temporary, since the plan transitions to the usage-based single Enterprise seat at the next contract renewal. That seat carries no individual token allowance, and all usage across the organization is billed together at API rates.